Five read-only values describe the web search configuration of a Managed Agents agent on Amazon Bedrock when it is read through Terraform. There is a boolean, `enabled`, and a pair of string lists, `allowed_domains` and `blocked_domains`. Tool execution has a permission policy in `permission_policy`, and the approximate user location used to localize search results sits in `user_location`. All five come from the Anthropic Terraform provider's `anthropic_beta_bedrock_agent` data source, grouped in its `web_search` block at this path:

```text
tools.agent_toolset_20260401.configs.web_search
```